**Is there a master list of Claude API latency tricks? I was planning to put every one in our optimization plan so nothing gets missed.**

A complete list is the weaker plan, since most latency levers won't earn a place on any given workload. Pick a few that match where your wait is, and give a reason for each. If a long prompt is read again on every call, prompt caching with static content first is a candidate, though on a short prompt the gain in seconds can be too small to see. If slow tools fill the time between calls, consider running independent read-only calls concurrently. A lever that fits but costs extra should stay on the list, marked as costing more.